**Tenant policies to review before Claude Code signs in through a browser**

A Conditional Access policy that requires token protection can't be satisfied by any browser, so Claude Code's browser sign-in, used in place of the Entra broker, won't pass it. Policies that check the device can be met, provided developers' browsers are configured to identify the device. Some Microsoft Entra tenants also need consent granted for a scope before administrators enable this sign-in; that scope is `offline_access`.